**I'd prefer not to trust server-generated proofs. Is there a lower-level way to check the Access Transparency log?**

Yes: work from the hash tiles. The transparency log (beta) follows the C2SP tlog-tiles format, and its tiles of hashes are the primary interface. The proof endpoints exist only as a convenience. A tlog-tiles client that supports ECDSA note keys can compute both inclusion proofs (an event is in the log) and consistency proofs (the log extends an earlier checkpoint) from the tiles.

Since the log is read through the Compliance API, a generic client needs a thin wrapper. It must send the `x-api-key` and `anthropic-version` headers, and add the `organization_id` parameter when you use a parent-organization key.